**Five fields in a list of pending DocuSign envelopes**

Five fields describe the envelopes in the list Claude receives when it looks up contracts awaiting signature in DocuSign: `envelopeId`, `emailSubject`, `createdDateTime`, `status` and `recipients`. This field list comes from the DocuSign reference of the contract-review skill, part of Anthropic's Small Business plugin in the anthropics/knowledge-work-plugins repository. The reference gives it as the output of the DocuSign MCP tool `getEnvelopes`, called for example like this:

```
Tool: getEnvelopes
Params: { status: "sent" }  // or "delivered"
```